# Specification: a state machine for Claude API wait calls

With async tools on the Claude API (on a model that supports them), Claude calls the `wait` tool to pause for slow work. A *late result* is a result sent afterward for an async call. The application's handler has three states.

**RECEIVED.** Move to HOLDING only if an async call is running and `wait` is the response's sole call. Server tool calls and MCP connector calls with no result count as other calls. Otherwise go straight to ANSWERING.

**HOLDING.** The call stays unanswered until the first of three events: a running call has a result to send, the user writes, or time runs out. The limit is the lower of Claude's `timeout_seconds` and the tool's `max_wait_seconds`. With neither there is no limit, so consider setting your own. Outlasting the cache's lifetime loses the cache. Claude can wait again afterward, so abandoning stuck work means ending its call.

**ANSWERING.** Put an ordinary `tool_result`, never a running one, in the next `user` message with any late results. Anthropic recommends this wording, which the API doesn't check:

| Message | `content` |
| --- | --- |
| Carries a late result, running or final | `A result arrived.` |
| No late result, a call still running | `No news. The wait ended after {seconds} seconds.` |
| No late result, nothing running | `No call is running.` |

`{seconds}` is the whole seconds spent in HOLDING, or `0` if that state was skipped.

When a user message ended the hold, the user's text goes last, after late results. If a call stays running, Anthropic recommends appending a space and this text to `content`:

```text
If a message from the user follows that you have not answered and it needs a tool call, make that call now. Otherwise write your reply in a response with no call, even if you can only say that the work is still running. Do not call wait in that response.
```